Suppose a user writes "Summarize pyproject.toml and README.md." and the application offers a `read_file` tool. Both files are named outright, so the expected result is one response that holds two tool calls, one for each path. This is parallel tool calling, and Claude Fable 5.1 usually does it whenever a request spells out multiple things to retrieve. Developers on the Claude API mostly see different behavior in coding or computer-use agent loops, in which independent steps go unstated.